"What happens to the support team if our identity provider has a bad afternoon?" A help desk manager at a retailer asked this before agreeing to let agents connect to their ticketing tool in Claude without signing in. Her company is on a Claude Enterprise plan, where custom roles offer two connection methods for connectors. Individually means members sign in with their own account. Managed authorization (beta) means members connect automatically through the organization's identity provider.

A connector can have both methods turned on. In that case Claude tries managed authorization first. If it fails, members can still sign in individually with their own account, so they aren't locked out of the connector while the identity provider issue gets resolved. The fallback depends on both methods being on for that connector. Admins set connection methods under Organization settings > Roles, on the role's Connectors tab, using How members connect.